**How a `$.clock.every` callback runs in a Claude Code mod**

`$.clock.every` is the repeating timer in the Claude Code mods API, and its callback executes outside any event. Two things follow: the callback continues to fire between turns, and firing doesn't begin a turn. An exception doesn't end the schedule either. When the callback throws, Claude Code writes the error to the debug log, and the next interval triggers the callback again.